**Q: We're on Claude Opus 4.8 now and plan to add a Sonnet and a Haiku model later. Will Resumable Messages work with all of them?**

Your current model is covered, and the others depend on the version you pick. Resumable Messages (beta, header `resumption-2026-10-08`) on the Claude Platform supports these models:

- Fable: `claude-fable-5-2`, `claude-fable-5-1`, `claude-fable-5`
- Mythos: `claude-mythos-5-2`, `claude-mythos-5-1`, `claude-mythos-5`
- Opus: `claude-opus-5-6`, `claude-opus-5-5`, `claude-opus-5`, `claude-opus-4-8`
- Sonnet: `claude-sonnet-5-6`, `claude-sonnet-5-5`, `claude-sonnet-5`
- Haiku: `claude-haiku-5-5`

That gives you three Sonnet choices and one Haiku choice, `claude-haiku-5-5`. Of the fourteen supported models, `claude-opus-4-8` is the only one with a version number below 5.